Ingrid's MCP server signs its outgoing event POSTs with a private key, and a partner asks where to find the public half. Her first thought is the OAuth key URL her login system already exposes.

That is the wrong place under the MCP Events extension (SEP-3415, created 2026-10-05, status Final). The OAuth `jwks_uri` (RFC 8414) holds the authorization server's token-signing keys. Keys for the optional `v1a,` webhook signature belong on the server's Server Card, on the remote entry for the MCP endpoint, in the `signingKeys` member of:

```
remotes[].extensionsInfo["io.modelcontextprotocol/events"].webhooks
```

The value is a JWK set of ed25519 keys (`kty: "OKP"`, `crv: "Ed25519"`), and each key carries a `kid`. To rotate, Ingrid publishes the new key alongside the old one. This location depends on ext-server-card#55, the pull request that adds the `extensionsInfo` map to Server Card remotes.